**Federation settings win over the Google Cloud ones**

A shell that was set up for Anthropic's Workload Identity Federation holds variables that take priority when the `ant` CLI (version 1.43.0 or newer) is pointed at Claude Models on Google Cloud (Anthropic managed). Because each variable outranks the Google Cloud project and workspace settings, clearing only some of them isn't enough. The five names to unset are `ANTHROPIC_FEDERATION_RULE_ID`, `ANTHROPIC_ORGANIZATION_ID`, `ANTHROPIC_SERVICE_ACCOUNT_ID`, `ANTHROPIC_IDENTITY_TOKEN` and `ANTHROPIC_IDENTITY_TOKEN_FILE`.